**My kept-thinking test never throws an error, even when I mix models between calls. Am I safe to trust it?**

Don't trust it until you've checked the models. A model that can't read a thinking block drops it with no error, so the lack of an exception proves little. Testing thinking after Claude API compaction (beta, header `compact-2026-09-04`) calls for a model that runs the prefix check, the comparison of sent-back thinking with the conversation that produced it. Use that model for each step: the initial conversation, the compaction request and the follow-up request.

Claude Fable 5.1 was the first model to check sent-back thinking against the conversation. Pin it once and reuse the constant in every call:

```python
MODEL = "claude-fable-5-1"
```

On the follow-up, also confirm that `input_transformations` is empty, which shows that nothing was dropped.